**Questions and answers on the TomTom Maps MCP Server**

*What is the server said to do?*
Its Claude marketplace listing, published under the plugin name TomTom Maps, states that it "simplifies geospatial development by providing seamless access to TomTom's location services." Geospatial development here means building software that works with locations and maps.

*Which location services does the listing name?*
It mentions search, routing, traffic and dynamic map rendering, and it introduces them with the word "including." The same sentence ends with the phrase "with native modules bundled."

*How many tools does the plugin list?*
There are 15. Five have "search" in the name: `tomtom-fuzzy-search`, `tomtom-poi-search`, `tomtom-area-search`, `tomtom-ev-search` and `tomtom-search-along-route`. The other ten are `tomtom-geocode`, `tomtom-reverse-geocode`, `tomtom-nearby`, `tomtom-poi-categories`, `tomtom-routing`, `tomtom-reachable-range`, `tomtom-ev-routing`, `tomtom-traffic`, `tomtom-dynamic-map` and `tomtom-data-viz`.

*Which of them handle geocoding?*
Two do, and they open the tool list. The first is `tomtom-geocode` and the second is `tomtom-reverse-geocode`. In mapping terminology, geocoding finds the coordinates for an address, and the reverse operation finds the address for a set of coordinates.

*Do the tool names follow a pattern?*
All 15 are written in lowercase, begin with `tomtom-` and join their words with hyphens, as in `tomtom-reverse-geocode`.